# On-call runbook: Plugins API failures sorted by HTTP status

Use this when a job that calls the Plugins API (Claude Enterprise organizations only) fails. Start from the status, then read `error.details.error_code`, which appears when one status has several causes that call for different handling.

**400**
- `scan_failed`: the version's content scan blocks it from being served.
- `cmek_key_disabled` or `cmek_key_network_blocked`: the organization's customer-managed encryption key is unavailable. The plugin is not at fault, and restoring the key clears the error.
- `unsupported_charset`: an upload or `validate_archive` request declared a charset in `Content-Type` that is not UTF-8, ISO-8859-1, or US-ASCII. Drop the charset or use one of those three.

**403**
- `sandbox_egress_restricted`: the call started inside a sandbox in which Claude runs code, and that sandbox has restricted network access. Send it from outside the sandbox.
- A missing key scope also produces `403`, so read the code before changing scopes.

**409**
- `plugin_name_taken`: the marketplace already holds the name.
- `skill_name_taken`: a skill in a library marketplace plugin has the name of an organization skill.
- `scan_pending`: the version's `content_scan` still reads `processing`. Wait for the scan to end, then retry.

**503**
- `registration_pending`: storage of the files succeeded, but members cannot yet be given the plugin's skills. The upload was not lost, so do not resend it as though nothing arrived. Follow the Plugins API troubleshooting steps for this code first.

**A code missing from this list.** Anthropic might add codes. Handle an unfamiliar one exactly as you would handle its status with no code at all.